**My Claude API web search turn paused twice. In my loop I overwrite the assistant message with the newest paused response, since I figured it contains everything so far. Now I sometimes get a 400. Why?**

The assumption about the newest response is the problem. After a `pause_turn` stop reason, which the API returns when it suspends its server-side tool loop, each continuation response holds only the content generated since the previous pause. Earlier content isn't repeated.

By overwriting, you discard the work from the first paused response, and a request missing an earlier paused response can return a 400 error. Append each one instead. After two pauses, `messages` should hold your original message, then the first paused response, then the second, in the order you received them.